**Claude Desktop versions for connecting a computer (Pro, Max, Ultra)**

Claude Desktop is the app through which a Claude Code cloud session reaches your computer. On Pro, Max, and Ultra plans, the connection requires v5.11492.5 or later on macOS or Linux, or v19.28495.0 or later on x64 Windows. Connecting a Windows computer is rolling out gradually. Team plans can also connect a computer, under their own requirements. On all four plans, connecting works only in sessions you start yourself outside a project.